If an attacker steals an employee's Claude sign-in, the company wants that sign-in to be of little use from the attacker's network. Owners and primary owners of a Claude Enterprise organization can make it much harder to exploit by allowing the covered apps only from chosen IP ranges. The rule holds for everyone in the organization, owners among them, while personal accounts and other organizations stay open to anyone who is blocked. The feature is the Claude Enterprise IP allowlist, available in beta.